# Where secrets and sign-ins go in Claude Code 2.1.323

Tokens, keys and logins pass through several points in a Claude Code setup. The release of November 12, 2026 (version 2.1.323) changed five of them.

*Child processes.* Claude Code runs ripgrep and git for its own purposes. Its ripgrep and most of those internal git commands were stripped of most sign-in tokens and API keys. Consequently, a hook or credential helper started by one of these git commands cannot pick the values up any more.

*Saved permission rules.* When a user answers "don't ask again", the resulting allow rule is examined. If it appears to hold a secret, it stays valid for the current session and is never saved. A rule headed for a `settings.local.json` tracked by git gets the same treatment.

*Plugin files.* Chats on claude.ai and Cowork tasks began checking a plugin file for secret keys before sending it. If the file may hold one, the user is asked first.

*MCP sign-ins.* The tool with which Claude completes a sign-in to an MCP server started requesting confirmation, including in bypass and auto modes. When no one can be asked, as in `dontAsk` mode, use `/mcp`.

*Signing out.* Typing `/logout` in a background session used to do nothing. It was changed to behave as it does in a terminal: every session on the computer is signed out, stored MCP logins and plugin secrets are deleted, and the session ends.